A DAO bookkeeper sees a small gap on two tokens that the treasury has deposited in a liquidity pool, and he is unsure whether to raise it with the council.

In the report from the tres-asset-balance-validation skill, part of the TRES Finance plugin for Claude Code, the underlying tokens of LP (liquidity pool), staking and lending positions appear as individual rows in a dedicated purple area of the wallet card. TRES and DeBank amounts are compared there where TRES position data is available.

According to the skill, minor discrepancies on active LP positions are expected, because TRES and DeBank take their snapshots at different times. A Minor badge means a delta of 1–10%, so a gap of that size on his active pool tokens falls within what the skill anticipates.